**Why is `expires_at` null on one of my API keys?**

Looking at key details from the Claude API, I see a date on some keys and `null` on another. Is that missing data? And what format are these dates in?

It isn't missing data. On the `BetaAPIKey` object, which beta organization endpoints such as Disable API Key return, an `expires_at` of `null` means that the key never expires. Otherwise the field holds an RFC 3339 datetime string for when the key expires. The `created_at` field uses the same format and records when the key was created, for example `2024-10-30T23:58:27.427722Z`. When parsing, handle `expires_at` as either a string or `null`, and `created_at` as a string.